A project pinned to Python `anthropic` 0.91 or to `@anthropic-ai/sdk` 0.87 lacks a typed way to list the output files of a Claude Managed Agents (beta) session. Upgrading closes the gap: 0.92.0 is the first Python version with it, and 0.88.0 is the first TypeScript version. What those releases type is the `scope_id` parameter of `files.list`, which takes a session ID and must be accompanied by `betas: ["managed-agents-2026-04-01"]`.